**Q: I assumed dynamic workflows were generally available on the newest Claude models and only beta on older ones. Is that right?**

No. Dynamic workflows are in beta on every model, so choosing a newer one such as `claude-opus-5-6` or `claude-sonnet-5-6` doesn't move you out of the beta. The status is the same as on an older model such as `claude-sonnet-4-6`.

Dynamic workflows is the Claude Managed Agents feature that lets an agent write a workflow, which is a program that runs many agents and combines what they return, and then start a workflow run, which is one execution of that program. Whichever model your agent uses, the feature needs the beta header `managed-agents-2026-04-01`.